**Q: Is there any way to see which thinking blocks got thrown away when a conversation left Claude Fable 5.2 for another model?**

There is, through a beta header. Send `thinking-binding-controls-2026-08-01` in the `anthropic-beta` header, and the response's `input_transformations` field lists each dropped block with `reason: "model_binding_mismatch"`.

These drops happen when a conversation moves from Claude Fable 5.2 to a model that can't read its thinking blocks, such as Claude Fable 5.1. A router switch, a client-side retry or a classifier refusal fallback can all cause the move. The API removes the unreadable blocks and the request still succeeds, so no error tells you that the reasoning was lost.